A grants officer at a small nonprofit keeps a long funding-search prompt in a notes file. Each time he needs it, he hunts for the note, copies the text and pastes it into Claude. He has considered moving it into his instructions in Settings so that it is always there.

That move has a cost: whatever sits in the instructions in Settings is added to every chat, including chats that have nothing to do with funding. A skill solves both halves of the problem. A skill is a folder of written instructions that Claude reads in full only when a job needs them. With the funding search saved as a skill, he no longer finds and pastes the prompt, and his other chats do not carry its full text.